**Q: What was Ben Lafferty's overall verdict on Claude Opus 4.6?**

Lafferty, a Staff Engineer on Shopify's Assistants team, made three points in Anthropic's February 9, 2026 article about pre-launch early access. He said Claude Opus 4.6's instruction following was "significantly improved," adding that this was one of the first early access periods in which he had no substantial feedback to give. He called it the first model from Anthropic "that feels like a true collaborator in my day-to-day work." He also said, "The time horizon of tasks that I can hand off to the model continues to grow."